**Grading a generated file consistently**

Suppose a Claude Code plugin leads Claude to write a lengthy file, and the eval case must confirm that the content is right. Asking a judge model to read all of it through an `llm` grader invites verdicts that shift between runs, since long text increases that variation. A steadier signal comes from a check that covers the entire file identically on every run. In `claude plugin eval`, that check is a `regex` grader over the file's contents.